**Do Claude Code traces need their own collector address and certificates, separate from metrics and logs?**

No separate setup is required. Traces, a beta part of Claude Code's OpenTelemetry export, reuse the common OTLP configuration (OTLP is the OpenTelemetry export protocol). The endpoint, protocol, headers and mTLS client-certificate settings you already configured apply to spans too. For example, `OTEL_EXPORTER_OTLP_ENDPOINT`, `OTEL_EXPORTER_OTLP_PROTOCOL` and `OTEL_EXPORTER_OTLP_HEADERS` cover traces.

One caveat matters if you add trace-only settings yourself. On a machine with managed settings, Claude Code may remove per-signal credentials and endpoints that a developer set when it starts up. A per-signal setting applies to just one kind of telemetry, as `OTEL_EXPORTER_OTLP_TRACES_ENDPOINT` does for traces.